A platform administrator maintains a hand-written shell script that tries to add Claude Code to each team's Docker development environment. Some teams use VS Code, some GitHub Codespaces and some JetBrains IDEs, and the script has grown a branch for each.

The Claude Code Dev Container Feature does this job in one step. It installs Claude Code into any dev container, meaning an isolated environment defined once for a whole team, and works with any tool that supports the Dev Containers spec. It is declared in `.devcontainer/devcontainer.json`:

```json
"features": {
  "ghcr.io/anthropics/devcontainer-features/claude-code:1.0": {}
}
```

One part varies by editor. When the container is opened in VS Code or Codespaces, the feature adds the Claude Code VS Code extension as well. Other editors, JetBrains IDEs among them, ignore that part and still get Claude Code itself.